# How to tune memory sync on a Python `EnvironmentWorker`

In Claude Managed Agents (beta on the Claude API), a self-hosted worker downloads a session's memory stores into your sandbox and syncs the agent's edits back. Two constructor options on `EnvironmentWorker` govern this: `memory_sync_interval` and `memory_sync_deletions`. Pass them wherever you build the worker, a webhook handler included. The `ant` CLI worker always uses the defaults, so tuning calls for an SDK worker.

1. Make sure `/workspace` exists before the worker starts, along with a writable `/mnt/memory`.
2. Set `ANTHROPIC_ENVIRONMENT_KEY` and `ANTHROPIC_ENVIRONMENT_ID`.
3. Run the worker:

```python
import asyncio
import contextlib
import os
import signal
from anthropic import AsyncAnthropic
from anthropic.lib.environments import EnvironmentWorker


async def main() -> None:
    environment_key = os.environ["ANTHROPIC_ENVIRONMENT_KEY"]
    environment_id = os.environ["ANTHROPIC_ENVIRONMENT_ID"]
    async with AsyncAnthropic(auth_token=environment_key) as client:
        worker = EnvironmentWorker(
            client,
            environment_id=environment_id,
            environment_key=environment_key,
            workdir="/workspace",
            memory_sync_interval=10,  # seconds
            memory_sync_deletions="log_only",
        )
        task = asyncio.create_task(worker.run())
        loop = asyncio.get_running_loop()
        for signum in (signal.SIGINT, signal.SIGTERM):
            loop.add_signal_handler(signum, task.cancel)
        with contextlib.suppress(asyncio.CancelledError):
            await task


asyncio.run(main())
```

The value `10` means that at least 10 seconds separate two syncs while a session runs. The default is 15 seconds and the minimum is 5. TypeScript expresses the same setting as `memorySyncIntervalMs` with `10_000`, and Go as `MemorySyncInterval` with `10 * time.Second`. Lowering the interval shrinks the period in which another session reads stale memories, and it costs more memory store requests.

With `"log_only"` (`environments.MemorySyncDeletionsLogOnly` in Go), the worker performs the same checks as the default `"enabled"` mode when the agent deletes a memory file, but it only logs what it would have deleted from the store. Reading those logs shows what your workers would remove before you trust the enabled mode.